Three product teams at a telecom reach Claude in three ways: the router-setup helper uses Claude Platform (the Claude API, set up in the Claude Console), the billing explainer uses Claude Platform on AWS, and the coverage-map assistant uses Claude Models on Google Cloud (Anthropic managed). An architect hopes to standardize all of their self-owned buckets on one cloud.

Those buckets are the customer-owned storage required by Enterprise Frontier Safeguards (EFS), the beta that provides Zero Data Retention to eligible organizations. The provider depends on where Claude is used:

| Where you use Claude | Bucket provider |
| --- | --- |
| Claude Platform | Amazon S3 or Google Cloud Storage |
| Claude Platform on AWS | Amazon S3 |
| Claude Models on Google Cloud (Anthropic managed) | Google Cloud Storage |

Only the router-setup team has a choice. The other two teams are each fixed to a different provider, so no single cloud serves all three.